Weak matches can show up in results from the Claude Cookbook's Python tool search recipe with embeddings, published November 24, 2025. A search for "stock market data" limited to three tools brought back `get_stock_price` at 0.524 and `get_market_news` at 0.469, but also `calculate_compound_interest` at only 0.244. The reason is that the search has no similarity cutoff and simply keeps the highest-scoring tools up to the count set by `top_k`.